A founder who handles privacy himself, with an outside attorney on call, has just told a setup interview that he isn't a lawyer. He wants to see where that answer is saved and what it changes.

The cold-start-interview skill of the privacy-legal plugin (Anthropic's claude-for-legal repository) records it in the practice profile, the file that every other skill in the plugin reads:

```
~/.claude/plugins/config/claude-for-legal/privacy-legal/CLAUDE.md
```

After the opening questions about the user and the connectors, the skill writes two sections, `## Who's using this` and `## Available integrations`, immediately after `## Who we are`. It also updates `## Outputs` so the work-product header depends on the user's role. A lawyer gets "ATTORNEY WORK PRODUCT", while a non-lawyer like this founder gets research framing and attorney-review checkpoints before legally consequential steps.